What a C# program holds for an image, whether a Files API id, a link or encoded bytes, settles how it fills an `ImageBlockParam` for the Claude API. With a Files API id, the matching SDK type is `FileImageSource`. With a link, set `Url` on a `UrlImageSource`. With a base64 string, supply `Data` and a `MediaType` value such as `MediaType.ImagePng` on a `Base64ImageSource`. The chosen object is assigned to the block's `Source` property.